Billing for risk detection in self-hosted Claude Managed Agents follows the path that the model calls take. A review of a session is a request to Claude Haiku 5.5, and the request travels through the inference provider that your server uses to reach the model. That provider is therefore the party that bills you for the calls.